**How Existing Arrangements with Anthropic Affect EFS Access**

A company rarely arrives at Enterprise Frontier Safeguards (EFS) with a blank slate. It may already have agreements, settings and program memberships with Anthropic, and several of them change whether EFS is available. EFS is a beta offering, provided under the customer's agreement with Anthropic, such as the Commercial Terms of Service, the Service Specific Terms and the Internal use only terms.

The first thing to examine is protected health information (PHI). On Claude Platform, accepting the terms opens EFS only to organizations that don't process PHI. An organization that has HIPAA readiness turned on can't get EFS.

A Business Associate Agreement (BAA) with Anthropic does not lift the PHI restriction. It also matters on other platforms: with a BAA, EFS is not currently available on Claude Models on Google Cloud (Google managed) or on Amazon Bedrock.

One pairing has its own instruction. A company that has both a BAA with Anthropic and Legacy Zero Data Retention (ZDR) uses EFS in a new organization. It must not confirm that its current organization is free of PHI. That warning applies to both channels through which the confirmation could be given: the Verification Portal, which is Anthropic's site for applying to programs, and the company's account team.

Access programs are the last item. Some Anthropic access programs can't be combined with EFS, so a company should tell its Anthropic account team or Anthropic support which programs its organizations use. The Cyber Verification Program is one that can be used together with EFS.